The Mode 3 scan in the renewal-tracker skill, part of the commercial-legal plugin in Anthropic's claude-for-legal repository, is a one-time bulk load of the renewal register from the CLM (contract management system) and DocuSign. Once it is done, new renewals are ingested at review time instead. During the scan, any agreement whose renewal date can't be determined from metadata is flagged, because those contracts need a human to read them.